**I'd like to flip plugins and skills off for a day as a test. It's harmless since I can flip it back, isn't it?**

It can cost members their work. When a Claude Team or Enterprise organization turns plugins and skills off under **Policy** in **Organization settings**, Claude Desktop may remove the synced plugins and skills it saved on members' computers, along with any changes members made to them. Removal can include plugins your organization installs by default or requires, and plugins that members installed or uploaded to their own accounts.

When you turn the switch back on, those plugins and skills download again, but the members' changes don't come back. A short test carries the same risk, so the reversal restores the plugins and skills without guaranteeing members' edits.